Jotform Sign for Claude handles both what goes on a signable document and who signs it. On the document, the plugin can add signature fields, dates, initials, and other fillable fields. For routing, it can configure the recipients, the signing order in which they sign, and approval workflows. Both abilities appear among the key features in its Claude marketplace listing.